The developer of an email-triage product bills each business with that business's own Claude access token. Tokens expire within 1 hour, and her stopgap is a banner asking users to reconnect, which they find tiresome.

Refresh tokens remove the banner. In Linked billing, the beta feature that lets customers pay for Claude API usage through their own Claude organization, a refresh token fetches new access tokens without involving the customer. Obtaining one takes two steps.

First, she opens her OAuth app's **Permissions** tab in the Claude Console and turns on **Offline access**. This allows the app to ask for the `offline_access` scope. Second, whenever she sends a customer to approve, she asks for both scopes:

```
billing:attribution offline_access
```

Businesses that linked before the setting was on must approve again to give her a refresh token.